**Q: I'm writing the `search_tools` function for my MCP host. Is plain text matching good enough, or do I need vectors?**

Either can back `search_tools`, the meta-tool that a model calls to find tools in Model Context Protocol (MCP) progressive discovery, where definitions load only as needed.

A **keyword-based** strategy uses keyword matching such as BM25 or regex. It is simple and effective, particularly when tool names and descriptions are descriptive.

An **embedding-based** strategy uses vector-similarity retrieval over tool descriptions. It handles synonyms and semantic matching better than keyword matching does.

If your tools have clear names like `salesforce_updateRecord` along with descriptive text, keyword matching is a sound choice. If queries tend to use different words from the descriptions, embeddings are the better fit. A hybrid that scores across both rankings is also an option.